**Q: If an admin rotates a secret on our GitHub Enterprise configuration, does the secret end up in the activity log? And is each update event a full snapshot of the config?**

No to both. The Compliance API feed (`GET /v1/compliance/activities`) logs an admin's edit to a GitHub Enterprise (GHE) configuration as `ghe_configuration_updated`, returned as a `GheConfigurationUpdated` object. Secret credentials are never written into it. The record shows only whether a secret was replaced, through booleans such as `webhook_secret_updated`.

As for snapshots, previous/new field pairs are recorded just for the settings that changed in that particular update. If the admin renamed the configuration and left the port alone, `display_name` and `previous_display_name` are recorded while the `port` pair is not.